The beta headers `computer-use-2025-11-24` and `computer-use-2025-01-24` are the two listed for Claude's computer use tool, which gives Claude screenshot, mouse and keyboard control of a desktop. The tool also has two versions that predate the `computer_toolset_20260801` toolset: `computer_20251124` and `computer_20250124`. An integration built on either earlier version can be migrated to the toolset, on a model that supports the toolset.